The Belvo MCP connector for Claude, which lets Claude use a person's own financial information, has two tools for IMSS records, which are Mexican, and two tools for INSS records, which are Brazilian. The prefix of each name shows the record type: `imss_` for the first pair and `inss_` for the second.

```
imss_list_current_employments
imss_list_employment_records
inss_list_employments
inss_list_owners
```